`headers`, in a request's options in `@anthropic-ai/sdk` v1 (the TypeScript SDK for Claude API version `2026-10-21`), can give one request its own API key. The entry to set is `Authorization`, with the value `Bearer ` followed by the other key. An `X-Api-Key` entry replaced the client's key in v0, but in v1 it doesn't, and the request is sent with the client's key and the other key together.

```typescript
// In the request's options
headers: { Authorization: `Bearer ${otherKey}` }
```